Deals is the feature of the Bonsai plugin for Claude that covers the sales pipeline, the series of stages a prospective job passes through. With it, users track leads, assign a value to each deal and move deals from one pipeline stage to another. Bonsai says this keeps users aware of upcoming work and of the leads that need a follow-up. The sample request is "Add a $12,000 deal for Acme."